**`LoginFail_*` codes 7 to 13 and 100 in the Zoom Windows Meeting SDK**

`LoginFail_*` is the prefix of the Zoom Windows Meeting SDK's login error codes. The partner-built Zoom plugin's troubleshooting guide for v6.7.2.26830 lists these higher values:

| Code | Name | Meaning |
|---|---|---|
| 7 | `LoginFail_SMSCodeError` | SMS verification code error |
| 8 | `LoginFail_SMSCodeExpired` | SMS verification code expired |
| 9 | `LoginFail_PhoneNumberFormatInValid` | Phone number format invalid |
| 10 | `LoginFail_LoginTokenInvalid` | Login token is invalid |
| 11 | `LoginFail_UserDisagreeLoginDisclaimer` | User disagreed login disclaimer |
| 12 | `LoginFail_Mfa_Required` | MFA is required |
| 13 | `LoginFail_Need_Bitrthday_ask` | Date-of-birth information needed |
| 100 | `LoginFail_OtherIssue` | Other issue |

The name of code 13 is spelled "Bitrthday" as shown.